A medical coding specialist at a payer looks over the three data connectors a review tool requires. One covers providers, one covers diagnosis codes and one covers coverage policies. She asks where the procedure codes get checked.

The Prior Authorization Review Skill, published in the anthropics/healthcare repository, checks them on the web. During its first stage, the Intake & Assessment subskill, it validates CPT/HCPCS procedure codes by using WebFetch to reach the CMS Fee Schedule. This makes the fee schedule a fourth data source alongside the NPI, ICD-10 and CMS Coverage MCP connectors.

The specialist can watch it happen, because the skill requires notifications around WebFetch lookups as well as MCP calls. Before the lookup it displays "Validating procedure codes via CMS Fee Schedule..." and afterward "CPT/HCPCS codes validated via CMS Fee Schedule - [N] codes checked".